**We run campaigns on Instagram, Google and Bing. Which parts of Windsor.ai for Shopping Feeds handle each, and at what level of detail?**

Three skills in the Windsor.ai for Shopping Feeds plugin for Claude cover those channels, and each one both analyzes and manages its platform through Windsor.ai. Instagram falls under `facebook-ads`, which handles Meta Ads (Facebook and Instagram ad placements) with metrics at the campaign, ad set or ad level. For Google Ads, `google-ads` pulls campaign, ad group or keyword metrics, including cost, impressions and clicks. Bing belongs to `microsoft-ads`, the skill for Microsoft Advertising (Bing Ads), which pulls campaign, ad group, keyword or ad metrics such as spend.